**Q: Our team never calls the Messages API live. We only run message batches and Claude Managed Agents, so turning off the MCP connector can't touch us, right?**

It affects both of your workloads. When an organization admin disables **Allow access to the MCP connector** on the Claude Console's Capabilities page, each request in a message batch that includes `mcp_servers` gets an `errored` result. In Claude Managed Agents, sessions can no longer use MCP (Model Context Protocol) servers. Direct Messages API requests with `mcp_servers` fail too, with `organization_mcp_servers_disabled`.

The MCP connector is in beta. The setting that gates it is on by default, may take up to an hour to apply after a change, and is available on the Claude API, Claude Platform on AWS, and Claude Models on Google Cloud (Anthropic managed) only.